An engineer supporting a large organization's finance team watches a balance check stall while fetching DeFi holdings. A second attempt with a different query returns nothing at all.

The tres-asset-balance-validation skill in the TRES Finance plugin for Claude Code covers both symptoms. The TRES GraphQL query `internalAccount` times out for large organizations when it asks for both `balances` and `positions`. When it times out on positions, the skill tells Claude to use `getStatelessWalletsPositions` instead, called per wallet, platform and application.

The empty result has a specific cause to check. `getStatelessWalletsPositions` must be given the `application` parameter, because without it the query returns empty. If the engineer's fallback call came back blank, the skill's remedy is to ensure `application` is provided.